A full-year forecast of Zoom minutes made before month 3 is rated 'low' confidence, one made in months 3 to 5 is 'medium', and one made in month 6 or later is 'high'. The forecast itself takes the minutes used so far this year and adds the monthly average for each of the `12 - currentMonth` months still to come. Both rules belong to `projectAnnualUsage(ytdMinutes, currentMonth)` in the "Minutes Calculation for Billing" guide of the partner-built Zoom plugin (anthropics/knowledge-work-plugins).

```javascript
const monthsRemaining = 12 - currentMonth;
const monthlyAverage = ytdMinutes / currentMonth;
const projectedRemaining = monthlyAverage * monthsRemaining;
const projectedAnnual = ytdMinutes + projectedRemaining;
```

```javascript
confidence: currentMonth >= 6 ? 'high' : currentMonth >= 3 ? 'medium' : 'low'
```